**Briefing for platform teams: files and scripts around Model Builder**

Model Builder is the Claude Managed Agent template in `managed-agent-cookbooks/model-builder` of the GitHub repository anthropics/financial-services. Two scripts and one JSON file matter to a team that operates it.

**Which script deploys the agent?**
`deploy-managed-agent.sh` does. It is invoked from the template's directory with the agent's slug as its argument:

```bash
../../scripts/deploy-managed-agent.sh model-builder
```

**What has to be set beforehand?**
Three variables are exported first. `ANTHROPIC_API_KEY` holds the API key, while `CAPIQ_MCP_URL` and `DALOOPA_MCP_URL` hold the URLs of the CapIQ and Daloopa MCP (Model Context Protocol) connections:

```bash
export ANTHROPIC_API_KEY=sk-ant-...
export CAPIQ_MCP_URL=... DALOOPA_MCP_URL=...
```

**Where are sample steering events found?**
The template provides them in its `steering-examples.json` file. Every template in `managed-agent-cookbooks` ships with a file of that name, along with a README that covers the agent's security tier and handoffs.

**Which other agents can invoke Model Builder?**
The template names two callers from the same repository, `earnings-reviewer` (equity-research plugin) and `pitch-agent` (investment-banking plugin).

**What carries their requests?**
A second script, `scripts/orchestrate.py`, is responsible. When either agent invokes Model Builder, the script routes the caller's `handoff_request` to it. The two scripts have separate duties: `deploy-managed-agent.sh` creates the agent and its leaf workers, and `orchestrate.py` routes handoffs.